**Long Claude API requests that run out of time**

Messages API calls that take a long time should go through the streaming Messages API. A request that times out during processing is reported by the Claude API as `timeout_error`, the type associated with status 504. Don't rely on 504 alone to detect it: hitting the server's time limit before any response has begun can give a 500 that carries `timeout_error` in place of `api_error`.